On the train, Sofia photographed a whiteboard sketch and sent it from the mobile app to the Claude Code session she was messaging. Back at her desk, she wants the picture on her computer without emailing it to herself.

Where it landed depends on the type of session. If she was messaging a Remote Control session, the photo is already on her machine in `~/.claude/uploads/<session>/`. That folder holds files attached from the web or mobile app, along with photos attached from the mobile app. Claude Code deletes them once they are older than `cleanupPeriodDays`, 30 days by default, so she should copy the photo somewhere permanent.

If she was messaging a cloud session, searching her disk won't help. Claude Code saves that attachment in the cloud session's own environment, and it isn't stored on her machine.